**Has Anthropic written anything about agents for banks and finance firms? When did it come out?**

Yes. Anthropic published an article titled "Building AI agents for financial services" on October 30, 2025, filed under its Claude Platform product. The piece looks at how financial institutions are deploying autonomous AI systems to improve their operations while navigating two things that weigh heavily in finance: regulatory complexity and risk. It refers to banking, wealth management and insurance, gives examples from companies such as Intuit TurboTax, Brex, Block and Campfire, and discusses practical obstacles like connecting agents to decades-old core banking systems.